**I turned off every telemetry switch. So Anthropic logs nothing about our requests now, right?**

That's not the case. The telemetry switches on the **Telemetry & updates** page don't affect Anthropic's service logs. In an Enterprise Admin Console deployment of Claude Desktop, Anthropic stores service logs for the console, for Claude sign-in, and for the requests that users' apps send to Anthropic. An entry can include details such as organization and account IDs, IP address, user agent, the time, and the API route called with its result.

Anthropic also keeps analytics of the console and Claude sign-in, such as the pages a person views and the actions they take. The telemetry switches leave those analytics untouched too.